A freelance recruiter has one promising inquiry that needs a text this afternoon. He also expects dozens more next month and does not want to ask for the same thing each time. His question is whether he must choose between a single request and a standing rule.

The Zapier for Sales plugin, listed on the Claude marketplace, offers both modes. Its listing puts it this way: "Do it once from a chat or as an automation for every new lead or booked meeting." For today's inquiry, he can ask in a chat and have the task done one time. For next month's volume, he can set the task up as an automation, which then runs for every new lead. An automation in Zapier for Sales can also run for every booked meeting.